`aging_model_organisms_comparison.md` is the notes file that the research agent wrote with the Claude API memory tool (`memory_20250818`) during Session 1 of the Claude Cookbook context engineering demo (March 2026). Below its title, the file listed the four review files that had been read. Next came a status line: "Session status: COMPLETE — all four reviews read, notes synthesised". Structured sections per organism followed, beginning with C. elegans and its lifespan. A later session opening this file can see both the coverage so far and the findings.